Token rotation, not just initial provisioning, requires outbound 443 TCP to `api.anthropic.com`, so that path is still needed after an MCP tunnel on Claude Platform (research preview) is first deployed. The setup component is the part that uses it. Runtime connections to your private Model Context Protocol (MCP) servers have no fixed port: they follow your configuration and come from the proxy, Anthropic's routing component in the tunnel stack.